A cycling blogger received a free helmet from a manufacturer and has written a draft Bluesky post saying that it is lighter than its rivals. He is unsure whether the draft is open about the gift and whether the claim about weight holds up.

Both doubts fall within `bluesky-disclosure-and-claims-review`, a skill in the Bluesky Posts Skills plugin that Automations.app publishes in the Claude marketplace. The skill reviews organic post drafts on four points: commercial relationships, evidence-backed claims, privacy and editorial transparency. The free helmet is a matter of commercial relationships, and the weight comparison is a matter of evidence-backed claims. The review happens before a human publishes, so the blogger runs it on the draft rather than on a live post. He then revises the text and posts it himself, because the plugin is instruction-only and does not post.